**Headers for fetching memory history from api.anthropic.com**

A shell script that holds a memory store ID in `$MEMORY_STORE_ID` and an API key in `$ANTHROPIC_API_KEY` can fetch that store's version history with the command below. The beta header value is `agent-memory-2026-07-22`, and the version header value is `2026-10-21`.

```bash
curl https://api.anthropic.com/v1/memory_stores/$MEMORY_STORE_ID/memory_versions \
    -H "Authorization: Bearer $ANTHROPIC_API_KEY" \
    -H 'anthropic-beta: agent-memory-2026-07-22' \
    -H 'anthropic-version: 2026-10-21'
```

The request may also carry `anthropic-workspace-id`, an optional header. This is the Claude API's beta List Memory Versions endpoint.